**Which installed mod or hook goes first in Claude Code**

Suppose two mods you installed in Claude Code both handle `tool.call`, and one relies on the other. The mod that relies on the other goes first, because an installed mod precedes the mods listed under `dependencies` in its manifest. For two hooks in the same module, look at registration order instead: whichever `on` call `register` made first produces the hook that runs first. The `dependencies` rule applies among mods you install; where that group sits relative to an organization's or built-in mods depends on each mod's origin.